**Q: My manager wants a cost estimate before we ship a feature that uses the Python `AnthropicBedrock` client. Which AWS pages should I send her?**

AWS keeps its Bedrock pricing information in two places, so send her both links. The first is the Amazon Bedrock pricing page at https://aws.amazon.com/bedrock/pricing/. The second is the Bedrock pricing guide, which is part of the AWS documentation, at https://docs.aws.amazon.com/bedrock/latest/userguide/bedrock-pricing.html. These are the AWS pricing references for running Claude on Amazon Bedrock's `bedrock-runtime` endpoint, the one that serves the `InvokeModel` and `Converse` APIs and that the Python `AnthropicBedrock` client calls.